**The `cma` Helm release and the gateway upgrade**

The `cma` release, in the `cma` namespace, carries the sandbox-side egress gateway settings of self-hosted Claude Managed Agents on Kubernetes. Upgrading it applies what was edited in `cma-values.yaml`:

```bash
helm upgrade cma kubernetes/chart --namespace cma -f cma-values.yaml --wait
```

Should Helm stop on a conflict over `.spec.replicas`, scale the dispatcher to one replica and repeat the upgrade:

```bash
kubectl -n cma scale deployment cma-dispatcher --replicas=1
```

Run the upgrade from the top directory of the installed release's archive.